**Pre-launch checklist: running `managed-agents-secure`**

Use this list before releasing an agent built on Claude Managed Agents (beta). The `managed-agents-secure` subcommand is part of the `claude-api` skill bundled with Claude Code. It compares an agent's settings with the guide "Secure your Managed Agents deployment" and changes nothing.

**Prepare**

- [ ] Claude Code is current. Run `claude update` to upgrade it.
- [ ] The `ant` CLI is set up for the workspace that holds the agent, because the skill reads the agent through that CLI.
- [ ] You have the agent's ID. Put it after the subcommand, or supply it when the skill asks.
- [ ] You have decided about the local file search. By default the skill looks through the current folder's files for text that resembles a secret key. Ask it not to if you want that skipped.

**Run**

```text
/claude-api managed-agents-secure
```

The skill fetches the guide first. It then reads the agent, the agent's recent sessions and scheduled deployments, and the environments and vaults that those use.

**Review**

- [ ] Go through each setting that the report says to change, along with its recommended value. The check does not apply these changes.
- [ ] Answer the questions that the report lists as ones only you can answer.
- [ ] Read the list of what the skill did not read.
- [ ] Open any file flagged by the secret-key search. The skill lists only the names of matching files.